A future release of Claude for Healthcare will remove seven deprecated aliases, so the anthropics/healthcare README advises switching to `healthcare@healthcare`:

```bash
/plugin install healthcare@healthcare
```

For now the aliases can still be installed, and each resolves into the single `healthcare` plugin. They are the v1 per-skill and per-server plugin names: `pubmed`, `npi-registry`, `icd10-codes`, `cms-coverage`, `clinical-trial-protocol`, `fhir-developer` and `prior-auth-review`.